OAuth 2.0 access tokens issued by Google are what Claude Models on Google Cloud (Anthropic managed) accepts as proof of identity. A token has the scope `https://www.googleapis.com/auth/cloud-platform`, and every request presents one in an `Authorization: Bearer` header. The `x-api-key` header of a Claude API request must be left off. These tokens are short-lived, so for raw HTTP calls, generate a new one when you need it rather than storing it.